Reviewing the session log after an interrupted scan, a security analyst wants to know what exactly gets run again when a colleague asks for the scan to continue.

In the Claude Security plugin for Claude Code, a scan is a `Workflow` call. The recipe behind `/claude-security continue the scan` resumes a stopped scan by making that call again with the same `name` and the same `args`, and adding one field that carries the stopped call's Run ID:

```
resumeFromRunId: "<its Run ID>"
```

One kind of stop rules this out. If the notice of the stop said that safeguards stopped an agent, Claude makes no call. It ends with the recipe's closing procedure, called "No way on", in which it explains why the scan cannot continue and delivers what was recorded if the run directory holds `votes.json`.